# Student File and Teacher Guide Compared: k12-check-for-understanding

Claude produces two documents under the k12-check-for-understanding skill in Anthropic's k12-teacher-skills repository. One is the student file, which holds a brief formative math check. The other is the teacher guide, which says what each response reveals and what to do next. The skill's cross-cutting checklist has rules for each and rules that they share.

**The student file.** Only prompts, choices or response space, and the name/date line belong in it. Every student-facing sentence has to sit inside its grade band, counted on the stems and choices as written:

| Grades | Sentence length |
|---|---|
| K–2 | about 8 words |
| 3–5 | about 12 words, with at most one subordinate clause |
| 6–8 | about 15 words |

**The teacher guide.** This document routes responses to instruction, and the routing depends on how the distractors (wrong choices) are built. One must be a prerequisite gap and one an on-grade confusion. No two rows may route alike, and each next step has to name a sub-skill, a representation, or a task type.

**Both files.**

- Item text and the order of choices are identical between them.
- Every figure carries `<title>` and `<desc>`, with `role="img"` and `aria-labelledby`.
- A provenance marker is not allowed in either one, and neither may name a source.